A permissions failure when starting raw recording with the Zoom Meeting SDK calls for two checks: whether the required entitlements or features are in place, and whether app and OS permissions are granted. Because raw data is not equally available on every platform, three questions should always be asked too, namely which platform, which SDK variant, and whether the raw-data APIs in use are supported there. This pattern comes from the Zoom plugin's reference file "Forum-Derived Top Questions (Meeting SDK)".